Writing the handover notes for a hiking-trail planner, a developer reaches the part where Claude reads park websites and wants to describe accurately where the page content and requests end up.

The planner uses Claude Platform's web fetch tool. Fetched content is returned in the API response, and website publishers might retain request data, such as fetched URLs and request metadata, according to their own policies.

The tool is eligible for Zero Data Retention (ZDR), with restrictions for Covered Models. The version matters: `web_fetch_20260209` and later versions are not eligible for Legacy ZDR or EFS ZDR by default, because they use dynamic filtering, in which Claude runs code to filter fetched content. Setting `"allowed_callers": ["direct"]` on the tool turns dynamic filtering off. In a Python Messages API request:

```python
tools=[{
    "type": "web_fetch_20260318",
    "name": "web_fetch",
    "allowed_callers": ["direct"],
}]
```